A game studio's coding agent works for hours on a level editor, and its older history gets condensed into a recap so that the session can continue. The developer sized the token limits tightly around the recaps seen so far. An upgrade to Claude Opus 5.6 is next on the schedule.

Condensing a conversation into a summary this way is compaction. Any Messages API application that uses it should leave room for long summaries when migrating to Claude Opus 5.6. The step holds for every starting model, from Claude Opus 4.1 through Claude Opus 5.5, and for Claude Sonnet 5, 5.5, and 5.6.

The studio's developer should stop treating past recap lengths as the upper bound and allow extra space for longer ones. A long session on Claude Opus 5.6 in a development environment is the place to test this before production traffic switches over.